# Troubleshooting: a listed feature isn't working in Claude Desktop on 3P

Claude Desktop on third-party (3P) runs model inference through a provider your organization configures. Its everyday features include Chat, the Claude tab, Projects, Artifacts, Design and Slides, Memory, scheduled tasks, code execution for analysis, file access, upload and export, global languages, and Auto mode in the Claude tab. For the web it has the built-in browser, web search, Research and Claude in Chrome. Some features have limits or need setup, which explains the symptoms below.

**A scheduled task did not run on time.** Check whether the device was asleep. Sessions are local, apart from Code sessions over SSH, so scheduled tasks and long processes need an awake device. The missed task runs when the device wakes up.

**Web search is not working.** On Amazon Bedrock deployments, and on gateways that do not forward Anthropic server tools, a web search provider must be configured first.

**Claude in Chrome does not work with the app.** It works with 3P only in organizations managed from the Enterprise Admin Console.

**A Claude tab task has no Auto option.** An administrator has to set `autoModeEnabled` to `true`, and Auto needs a model that supports it.

**Auto is enabled, yet a new task starts in Manual.** This is expected. With the setting on, a new task opens in whichever mode the user last picked on that device, and in Manual if the user has never picked one.

**A scheduled task doesn't follow the mode picked for other tasks.** Scheduled tasks have their own permission mode.